**Measuring more than the main question in a trial**

Beyond its main question, a trial may want supporting evidence about the intervention's effect on the primary endpoint, or evidence of additional effects on the disease or condition. Measurements serving those aims, whether about efficacy, safety or both, are secondary endpoints. They correspond to secondary objectives, the goals that give further information on use of the intervention. These definitions appear in `FDA-Clinical-Protocol-Template.md`, the NIH/FDA protocol template in the clinical-trial-protocol skill of the anthropics/healthcare repository.